AdWhispr Ads & Marketing Agent, a Claude marketplace plugin for running ad accounts from chat, shows six items under "What's included" on its listing. They are ads-manager, agency-multi-account, brand-vs-brand, budget-reallocation, campaign-review and chatgpt-ads. Each item comes with a short description of what it does and when it should be used.